The security team at a fintech startup issues tokens that last fifteen minutes. The desktop administrator notices that her token-fetching script runs far less often than that and wonders how long the app reuses its output.

In Claude Desktop on 3P, Claude Desktop's third-party mode, the output of the credential helper (the executable set in `inferenceCredentialHelper`) is cached. The key `inferenceCredentialHelperTtlSec`, named "Helper script TTL" in the app and available since version 1.2581.0, sets how many seconds that cache lasts. It is an integer of 1 or more, and its default is 3600, which is one hour. When the cache expires, the script runs again. She sets it to `600`, so the script reruns after ten minutes.

Because the key is consent required, a value from a bootstrap server needs user approval unless machine-scoped device management set that server's address or `trustBootstrapDelivery` overrides it.